The memory tool in the Claude API gives Claude a directory of memory files in which to store information and from which to retrieve it in later conversations. Claude can perform four kinds of action on those files: create, read, update, and delete. Because the files persist between sessions, knowledge accumulates over time, and it does not all have to sit in the context window (the content Claude holds for the current conversation). The tool is stable and works with all Claude 4 and later models.